When a caller of the Anthropic SDK for TypeScript builds a request, SDK code is not supposed to drop, default, reorder or validate any part of it. Nor should the client repeat validation that the API already performs, or break on meeting a field, union variant or enum member unknown to its version. Reviewers of the anthropic-sdk-typescript repository report each of these as Important, following the file REVIEW.md.